**Rewind session to here in the Claude Code VS Code extension**

**Rewind session to here** replaces the current session with a copy that ends before the selected message. Code changes stay intact. The later messages can still be read by opening the original session under **Archived sessions**. The option requires Claude Code v2.1.339 or later, and the **New Look** setting must be on. You find it by hovering over a message in the chat panel and clicking that message's rewind button.